Getting @Claude working in a Slack on-call channel takes five actions reserved for a Claude organization Owner. The Slack workspace has to be paired with the organization, and an identity created along with an access bundle of service-account credentials. Connections are then attached, and the bundle is scoped to the on-call channel, optionally to the workspace as well. Last, the usage balance is funded and a spend limit is set for the pilot. This Owner-only checklist for Claude Tag appears in the On-Call Kit's TAG-SETUP.md.